Comparing phones with laptops, a data analyst at a courier network charts Claude "views" per platform and concludes that one group of staff is much more engaged than the other. The chart counts `claude_chat_viewed` and similar events from the Compliance API Activity Feed.

That comparison is unsound. A `claude_*_viewed` activity is logged when a Claude app loads content from Anthropic's servers, and the web, desktop, and mobile apps do that at different moments. Some loads happen in the background. An app can also show a cached copy with no load at all, which leaves no event. The totals consequently differ from platform to platform, and they line up with neither the messages people sent nor the screens they saw. The chart can be titled as content loads, but it cannot stand in for engagement.